**The fallback model paused: who continues the turn?**

A turn may fall back after a refusal and then pause while the fallback model is working. On resumption, the fallback model carries on, because a paused turn is continued by whichever model paused it. This applies to Claude API requests that pair server-side fallback with the Resumable Messages beta (`resumption-2026-10-08`). The resuming request repeats the earlier values of two fields unchanged: `model` and `fallbacks`.